Square brackets give way to curly braces when an allowlist leaves the deprecated `mcp-client-2025-04-04` version of Claude's MCP connector (beta; it connects the Messages API to remote Model Context Protocol servers). The old form inside `tool_configuration` was an array of strings:

```json
"allowed_tools": ["tool1", "tool2"]
```

In the current format, every string becomes a key of its own, and the default for the server is switched off:

```json
"default_config": {"enabled": false},
"configs": {
  "tool1": {"enabled": true},
  "tool2": {"enabled": true}
}
```

Both fields belong to the MCPToolset, an `mcp_toolset` object in `tools`. The per-tool keys live in `configs`.